Being blocked from Claude Managed Agents sessions in the Claude Console while having a Workspace Developer's full access through an API key or `ant auth login` is the expected behavior of one Claude Platform role. The Console stops it from opening or starting sessions, opening memory stores, managing deployments, and downloading or deleting files on the Files page. Those blocks guard against seeing session content by accident and should not be treated as a security control. The role is Workspace Limited Developer, or `workspace_restricted_developer` in the Admin API.